**Q: I'm pretty new to all this. I'd like Claude to answer questions from my own documents, and people keep saying "RAG" at me. Does the Bedrock course on Claude Academy teach that, and how far does it go?**

It has a whole module on it. RAG stands for Retrieval Augmented Generation, and the Claude Academy course "Claude with Amazon Bedrock" opens that module with an introductory lesson. The lessons that follow, in order, are text chunking strategies, text embeddings, the full RAG flow, and implementing the RAG flow. From there the module goes further, into BM25 lexical search, a multi-search RAG pipeline, reranking results and contextual retrieval. A quiz on Retrieval Augmented Generation ends the module.